**Doesn't Anthropic verify that a key belongs to my customer when I register it for Enterprise Frontier Safeguards?**

It doesn't. Anthropic performs no ownership check on a customer key registered for Enterprise Frontier Safeguards (EFS) on Claude Platform, and whoever owns that key controls the encryption of your customer's data. The check falls to you, the platform company.

Before adding the key, look at the values the customer returned and confirm that the AWS account, Google Cloud project, or Azure tenant in them really is the customer's. Rely on your own records or on a contact you already trust. Finish this before registration, keeping in mind that attaching a key to the customer's linked workspace is permanent.